**Is Claude's centralized management still in beta? Our IT team held off on it.**

No, it has left beta. Anthropic's Claude changelog announced that centralized management is now generally available. The same announcement added support for more than one identity provider per company, so a company is no longer limited to a single provider. Centralized management is the arrangement in which a parent organization sits above a company's Claude Enterprise and eligible Claude Platform organizations and handles settings such as single sign-on for them. The changelog entry, titled "Centralized management is now generally available," is filed under the IT and admins department and lists the account types Enterprise and API.